Moving between an AI chat and visual editing is possible on the no-code platform Bubble because of how its agent builds. What the agent produces is expressed in the platform's own visual development language, so users can take either route as they launch and scale applications. The agent that does this is Bubble's Claude-powered AI agent.